`cache_creation_input_tokens` near the full conversation size on every Claude API request means the prompt cache is being rewritten each turn. Either the prefix changes upstream of the `cache_control` breakpoint, or the cause is one that payload diffing and cache diagnostics cannot localize. There are two such causes: server-side stripping of prior-turn thinking blocks (thinking enabled on a model that strips them) and a single turn appending more than 20 positions, which overruns the 20-block lookback window. Rule both out first from the model and the turn shape.